To price tokens served from the prompt cache, first find which group the Claude model belongs to, then multiply its base input price by that group's percentage. The multiplier is 10% by default. It drops to 2.5% for four models: Claude Mythos 5.1, Claude Mythos 5.2, Claude Fable 5.1, and Claude Fable 5.2. It is 5% for another four: Claude Opus 5.5, Claude Opus 5.6, Claude Sonnet 5.5, and Claude Sonnet 5.6. The result is the model's cache read price, for instance $0.10 per million tokens on Sonnet 5.6.